`grade` is the only field from which the `/claude-api build-eval` report adapter reads per-case scores. It accepts a bool, a number or a `{metric_id: number}` dict, and judge rubrics can add an `explanation: {metric_id: str}` sibling. Once the eval of a Claude app declares several metrics, only the dict works, and every id must be filled on every case. A bare bool or number in that situation renders as dashes in every metric column.

```json
{"grade": {"precision": 1.0, "recall": 1.0, "specificity": 0.0}}
```